`ant profile list` shows the profiles of the Claude Platform `ant` CLI and marks the active one with an asterisk.

```bash
ant profile list
```

Run it ahead of an admin sign-in, meaning a login with the `org:admin` scope for managing a Claude Console organization. That login makes its own profile the active one. Writing down the starred name beforehand tells you which profile to return to once the admin work is over.